**I've retrieved my Managed Agents memory store on Amazon Bedrock, so I assumed my session was now using it. Is there another step to connect the two?**

Yes, attaching is its own step. On Amazon Bedrock, a Managed Agents memory store (a named container for agent memories) is attached to a session via the session's `resources[]` array. That array is where the link between session and store is made.

The beta call `GET /anthropic/v1/memory_stores/{memory_store_id}` does something different. It takes only the store's `memstore_...` ID as its path parameter and returns the store as a `BetaManagedAgentsBedrockMemoryStore` object. Use `resources[]` when you want a session to have the store, and use the `GET` request when you want to read the store's details.